**Why colleagues don't get a plugin that one member uploaded**

A plugin that works for one person in a Claude Team or Enterprise organization but appears for nobody else may have been uploaded as a personal install. Personal uploads don't reach the rest of the organization. That person can pass the plugin to particular colleagues or groups, provided sharing is turned on. This single-member scope applies to any plugin uploaded through a member's own Customize menu.